# Decision guide: moving files in or out of Gmail and Google Drive with Claude Desktop

Claude Desktop on third-party inference treats reading email attachments and sending files as separate features of its managed MCP servers, the servers an administrator defines as `managedMcpServers` entries. Choose by the direction in which the file travels.

**Users want Claude to open or save a file that arrived by email.** This is the attachment download feature. It needs Claude Desktop 19.56994.0 or later, a managed entry for Google's Gmail server, and the Gmail API enabled in the organization's Google Cloud project. Each attachment can be up to 12 MB. Access is governed by `toolPolicy`, the rules for the server's tools. The rule for `get_message` extends to downloads, and when the `download_gmail_attachment` tool has a rule too, the stricter one decides.

**Users want Claude to attach a file to a Gmail email or draft, or upload it to Google Drive.** This is file sending. It needs Claude Desktop 20.10192.0 or later and `mcpFileUploadsEnabled` set to `true`. The setting reaches beyond Google: it also lets Claude send files to the organization's other managed servers.

| | Open attachments | Send files |
| - | - | - |
| Minimum Claude Desktop version | 19.56994.0 | 20.10192.0 |
| Google services | Gmail | Gmail and Google Drive |
| Key control | `toolPolicy` rules | `mcpFileUploadsEnabled` |

**Users want both directions.** Deploy 20.10192.0 or later, which meets both version minimums, and complete both sets of configuration.